A coding assistant that condenses its first hour of work into a short recap, then keeps the last few turns verbatim, has a decision to make about the thinking blocks in those turns. On Claude models with preserved thinking, they no longer match the history before them, so the Claude API's prefix check rejects them and the request can get a 400 error. There are two ways forward. The application can delete that thinking itself before sending, or it can leave the blocks in and send `"drop_block"`, an option that uses the `thinking-binding-controls-2026-08-01` beta.